`RUNBOOK.md` is a file that accompanies `zoom-video-sdk-macos`, the Zoom plugin's skill for building custom macOS desktop video session apps with the Zoom Video SDK. The skill links to it under its "Operations" heading and describes it as a "5-minute preflight and debugging checklist." It is listed separately from the skill's nine numbered "Start Here" files.